A round spent sorting failures by root cause produces no content edit for a Claude-powered app, so it has no diff to record. What it does produce is a tally per cause, and that tally directs the next work: a grader fix for grader disagreement, a harness fix for harness / infra, reorganization for structural cases, continued content rounds for artifact gaps, and more reps or a new target for variance. The `/claude-api hillclimb` workflow keeps this tally in `vN/change.md` for the categorization round.